# Design note: why approval errors can't drive an "unapproved customers" report

**Context.** Our platform offers Enterprise Frontier Safeguards (EFS) on Claude Platform. In a workspace with EFS on, Anthropic can refuse a request with a 400 error, and `error.details.error_code` holds one of three approval codes.

**Proposal.** List unapproved user profiles by collecting these refusals. The Python sketch works on the parsed error body:

```python
APPROVAL_CODES = {
    "storage_not_approved",
    "human_review_exemption_not_approved",
    "access_transparency_not_approved",
}

def looks_unapproved(body):
    return body["error"]["details"]["error_code"] in APPROVAL_CODES
```

**Decision: rejected.** The function recognizes the codes, but the report would be wrong in both directions.

*It misses profiles.* Some requests from an unapproved user profile might not be refused, so they leave no error to count. EFS still applies to those requests, and their safety data goes to the workspace's bucket.

*It blames the wrong thing.* A request without an approved user profile ID is only one cause. The platform's own requests can be refused too, and they shouldn't be sent through that workspace. The `storage` or `human_review_exemption` feature may be `inactive`, which calls for the inactive-feature fix if it lasts beyond a few minutes. Refusals can also continue with both features `active`; after a few minutes of that, we ask the Anthropic account team.

*It mixes workspaces.* The workspace without EFS can also return `access_transparency_not_approved`. Those requests follow the procedure for customers without EFS, so a log that pools both workspaces would send them down the wrong path.

**What we keep.** The codes stay in our logs, tagged by workspace, as a starting point for checking these causes one request at a time.